For a new semester, Professor Okafor wants a fresh table of student projects placed under her course page, and she may rename or move it later. In the Notion API, as the notion-api skill of the claude-tag-plugins repository lays it out, `POST /databases` creates the database:

```
POST /databases
{parent:{page_id}, title, initial_data_source:{properties}}
```

The course page's ID goes in `parent`, and the schema goes in `initial_data_source`, since a database is a container whose data sources hold the schema and rows. The `properties` must include exactly one property of the `title` type, neither zero nor two. To rename or move the table afterward, she calls `PATCH /databases/{id}`, which updates container-level attributes: `title`, `description`, `icon`, `is_inline` and `parent`.